**A refused header when `ant` calls Anthropic-managed Google Cloud**

Naming the workspace the wrong way causes trouble when the `ant` CLI (1.43.0 or later) talks to Claude Models on Google Cloud (Anthropic managed). The workspace settings with Google Cloud in their names, such as `--google-cloud-workspace-id`, are the right ones. Two similarly named settings add a header that the platform will not accept, and both have to go: the `--workspace-id` flag and the `ANTHROPIC_WORKSPACE_ID` environment variable.

```bash
unset ANTHROPIC_WORKSPACE_ID   # and don't pass --workspace-id
```